When a tunnel client in a Helm install of the Claude Enterprise MCP tunnel stack is stopping, calls that are still open get 60 seconds to end unless the chart is configured differently. An operator who wants to give them longer can raise that period, up to a ceiling of 300 seconds. The chart value that controls it is `gateway.drainSeconds`.